**How to finish a turn with suggestion chips in commerce-agents**

Suggestion chips are short tappable replies, and in anthropics/commerce-agents a tapped chip is sent as the next user message. The commerce-ui-tools skill of the commerce-builder plugin lays out how to produce them.

**Use the one chip tool.** `present_suggestions` carries the turn's chips, up to four. Chips appear in no other payload, whether built-in or extension.

**Time the call.** The model calls `present_suggestions` in the same round as the last component of the turn. When a turn has no component, the call goes out on its own.

**Expect sanitizing.** `sanitize_suggestion_chips` in `commerce_common/fencing.py` runs on `PresentSuggestionsPayload`. It removes invisible and control characters, collapses whitespace, discards empty chips, and caps them at 80 characters each and four in total. If no chip survives, the payload fails.

**Place the reply text according to the model.** The skill says that the 5.5 models return text written beside a tool call as a thinking block, which no host shows, so the reply's text is the turn's last round, and that round calls no tool. On an earlier model the text comes ahead of the components, and the turn ends on a round of clean components with `present_suggestions` beside them (`close_on_presentation`, and `round_closes_turn` in `commerce_common/turn.py`). The Agent SDK runtimes achieve this with a `PostToolBatch` hook, `close_on_presentation_hook` in `commerce_common/agent_sdk.py`.

**Write the rules in the right layer.** Composition rules, such as which component ends a turn, that text carries the reasoning and that cards carry the data, belong in static prompt material. The line saying when to use a given component is its tool description.

**Mind merchant approval.** Under host approval, the merchant prompt says that no chip approves or applies.